A developer at a logistics firm built a TypeScript agent that returns shipment summaries as JSON. She turned on live updates so the screen would not sit blank, and her listener began receiving JSON fragments that she pushed straight into the database.

Those fragments are not the final answer. In the Claude Agent SDK, setting `includePartialMessages` (TypeScript) or `include_partial_messages` (Python) to true makes the SDK yield raw API events as they arrive. When the agent also uses structured outputs, the feature for typed JSON responses, the JSON streams as a tool call's `input_json_delta` chunks. These chunks are unvalidated. Only the validated result reaches `structured_output` on the final `ResultMessage`.

She can keep using the chunks as a sign of progress, but the database write should wait for the message whose `type` is `"result"` and take its value from `structured_output`.